**Worked example: what prompt caching costs on Claude Opus 5.6**

Prompt caching bills a reused prompt prefix at different rates from normal input: one rate to write it to the cache, another to read it back (a cache hit). On Claude Opus 5.6 and Claude Opus 5.5, the prices per million tokens are $4 for base input, $5 for 5-minute cache writes, $8 for 1-hour cache writes, $0.20 for cache hits and refreshes, and $20 for output.

Take a 50,000-token prefix sent in ten requests, each starting within 5 minutes of the start of the one before, and count only the prefix.

* Uncached: 10 × 0.05 MTok × $4 = $2.00
* Cached with the 5-minute lifetime: one write at 0.05 × $5 = $0.25, plus nine hits at 0.05 × $0.20 = $0.01 each, for $0.34 in total
* Cached with the 1-hour lifetime: one write at 0.05 × $8 = $0.40, plus $0.09 in hits, for $0.49

The write prices come from two multipliers on base input: 1.25 for the 5-minute TTL and 2 for the 1-hour TTL. The hit multiplier depends on the model, and for Opus 5.6 it is 0.05x.

Repeating the 5-minute case on two other models:

| Model | Base input | 5m write | 1h write | Hit | Output | Uncached | Cached |
| --- | --- | --- | --- | --- | --- | --- | --- |
| Claude Sonnet 5.6 or 5.5 | $2 | $2.50 | $4 | $0.10 | $10 | $1.00 | $0.17 |
| Claude Fable 5.2 | $8 | $10 | $16 | $0.20 | $40 | $4.00 | $0.59 |

Sonnet 5.6 and 5.5 read at 0.05x base input, while Fable 5.2 reads at 0.025x.